# How to recover when `claude mcp login` can't complete authentication

`claude mcp login <name>` signs Claude Code in to a remote MCP server with OAuth from your shell. When it prints `Couldn't complete authentication for "<name>":`, read the text after the colon and note whether the browser step had already succeeded.

**1. The sign-in never started.** Claude Code won't begin OAuth when the server's configured `url` doesn't parse as a URL. Unless it has a more specific configuration problem to report, the output is:

```text
Couldn't complete authentication for "<name>": This server's URL is missing or not a valid URL, so sign-in can't start. Fix the URL in its MCP config (or set the environment variable it uses) and try again.
```

Open the place where the server is configured and put the real endpoint in `url`. If the entry uses a `${VAR}` reference, set the environment variable it names. Then run the sign-in again.

**2. The browser step worked, then the command failed.** On the v2 MCP runtime, the text after the prefix may be:

```text
Refusing to send credentials to non-https token endpoint 'http://192.168.1.50:8123/oauth/token'. OAuth token requests MUST use TLS (localhost / *.localhost / 127.0.0.1 / ::1 are exempt).
```

This one also appears under the server's menu in `/mcp`, and it recurs on token refresh. Serving the token endpoint over HTTPS resolves it.

**3. The error shows `from the MCP SDK for` and a redacted URL.** The server URL has a query string or a long random-looking path segment, which Claude Code regards as possibly secret, so it redacted the MCP SDK's sign-in error before displaying or logging it. Different SDK errors share this shape. It can be the non-https refusal from step 2 only if the token endpoint uses `http://` somewhere other than `localhost`, `*.localhost`, `127.0.0.1`, or `::1`.